**What a scheduled Claude Code cloud run can reach**

To work out what a scheduled run in the cloud can reach over the network, look at the Claude Code cloud environment it uses. Scheduled runs share their environments, and the network access levels such as **Limited** and **None**, with cloud sessions started from the Desktop app, the Claude mobile app, claude.ai/code, or `claude --cloud`. The Claude Code feature that produces these runs is cloud scheduled tasks.